Six product lines at a garden-equipment maker each have their own Claude workspace, and the developer who oversees them would like Anthropic staff views logged everywhere without handling six setups.

Access Transparency turns on at one of two scopes. For the whole organization, he contacts the Anthropic account representative. Anthropic confirms that the organization meets the eligibility criteria and enables the capability at the organization level, which covers all workspaces. The `anthropic_access` activities then appear in the Compliance API Activity Feed.

The other route works per workspace. An organization with Enterprise Frontier Safeguards or Enterprise Data Controls doesn't need to make a request. On Claude Platform, Claude Platform on AWS and Claude Models on Google Cloud (Anthropic managed), Access Transparency turns on automatically for a workspace after certain steps are taken there. Workspaces where it isn't on get no records, so the organization-level request matches his goal.